Ranking, comparing, trending or simply reporting search ad results by spend, clicks, impressions, conversions, click-through rate (CTR), cost per click (CPC), cost per acquisition (CPA) or return on ad spend (ROAS) is possible from Claude through Windsor.ai. This analysis spans Google Ads, Microsoft Ads (Bing Ads) and Yahoo! JAPAN Ads. Within the Windsor.ai for Search Ads plugin, the skill responsible is `search-ads-insights`.